The `/pre-meeting` skill in Anthropic's Claude for Financial Advisors plugin checks a household's key dates against a set of age milestone triggers while filling in Planning Opportunities. The triggers are turning 50 (catch-up contributions), 59½ (penalty-free withdrawals), 62-70 (Social Security), 65 (Medicare) and the RMD age, meaning the age for required minimum distributions. A member at or approaching any of them is listed as an opportunity.